**PDF Viewer plugin**

The PDF Viewer plugin is one of Anthropic's own plugins, kept in the `pdf-viewer` folder of the anthropics/knowledge-work-plugins repository on GitHub. It lets a user view, annotate and sign PDFs in a live interactive viewer. Inside that viewer, a person can mark up contracts, fill forms with visual feedback, stamp approvals and place signatures. Once the work is finished, the annotated copy of the document can be downloaded.